**`aws_review` on Bedrock: project setting or account setting? One call or many?**

It is an account setting, and it takes one call per Region. A platform that serves Claude to its own customers on Amazon Bedrock sets the `aws_review` retention mode on its AWS account with `put-account-data-retention`:

```bash
aws bedrock put-account-data-retention --mode aws_review --region us-east-1
```

A single call does not set the mode for all Regions, so run the command in each Region that you use. The mode is needed to serve Claude Fable models or Claude Opus 5.6 to end customers without Enterprise Frontier Safeguards (EFS). Those customers don't need a Bedrock project at all.